A game studio's tools engineer is connecting Claude in Slack to three things: a design tool that needs an OAuth sign-in, a public status service that needs no login, and the studio's code on GitHub. He planned to script all three as stored secrets and can't work out what secret to send.

None of the three should be a Claude Tag Bundle credential added through the Claude Tag API (beta, Claude Enterprise organizations only). A Bundle can hold credentials that let Claude work with outside services from Slack, and those credentials fit services that take an API key, a password, or a private key. His services each take another route:

- The design tool uses an OAuth sign-in, so he adds a connector to the Bundle in claude.ai. The same applies to a service that uses a client secret.
- The status service needs no credential, so he allows its host.
- For GitHub, he adds repositories to the Bundle.